A Linux user who wants to dictate into almost any application can do it on X11 with a Free, Pro, Max, or Ultra plan. The feature that provides this is quick write, a beta capability of Claude Desktop, whose Linux version is itself in beta. Speaking a message within a Claude chat also works on Linux. One piece is missing there, however: the shortcut named "Dictate a new chat message" can't be used.